**Limits that apply with thinking**

Thinking limits are the restrictions that a Claude API request is subject to when it uses thinking, the feature that lets Claude reason before answering. Anthropic lists them in its thinking configuration reference, next to per-model behavior and display defaults. Some rules around thinking surface as 400 `invalid_request_error` responses. Adaptive thinking, for instance, takes no token budget:

```text
thinking.adaptive.budget_tokens: Extra inputs are not permitted
```

The fix is to remove `budget_tokens` and set effort.